# Questions and Answers on AI Change Management in Life Sciences

*The answers reflect Anthropic's Enterprise AI Transformation Guide for Life Sciences.*

**What does an organization stand to gain, and what stands in the way?**
The guide points to productivity gains of 20 to 30 percent and large cuts in documentation time. It asks leaders to understand the obstacles as well: the upfront investment, the complexity of regulation, hurdles in data integration, and the need to keep scientific judgment central to every result.

**Is good technology enough to secure adoption?**
No. People and scientific workflows have to evolve together with the technology. Adoption suffers where change management is an afterthought, particularly when scientists perceive AI as extra work rather than relief from it.

**How should impact be measured?**
Leaders are advised to commit to measuring the actual effect on scientific workflows, not only technical metrics.

**What happens to an application that fails to deliver?**
Leaders should commit to sunsetting it. That commitment is part of a direct response to scientific skepticism, alongside acknowledging earlier technology disappointments, giving scientists clear channels for feedback and influence over the rollout, and making clear that AI enhances scientific judgment rather than replacing it.

**Who carries the effort outside the AI steering committee?**
Implementation champions do, at every level. They include respected managers with influence over peers, technical experts familiar with both legacy systems and AI, energetic early adopters, and thoughtful skeptics whose questions expose real risks. The guide says to give them additional training, direct access to leadership, and recognition that makes their advocacy visible across the organization.